**Calling List RBAC Group Claude Code Managed Settings with curl**

List RBAC Group Claude Code Managed Settings returns the RBAC Groups that have Claude Code managed settings, highest precedence first. This curl command calls it:

```bash
curl https://api.anthropic.com/v1/organizations/claude_code/managed_settings/rbac_groups \
    -H 'anthropic-version: 2026-10-21' \
    -H 'anthropic-beta: ce-claude-code-managed-settings-2026-10-06' \
    -H "Authorization: Bearer $ANTHROPIC_API_KEY"
```

`$ANTHROPIC_API_KEY` must hold an organization-level Admin API key with the `read:claude_code_managed_settings` scope. The Claude Code Managed Settings API is in beta and serves Claude Enterprise organizations only.